When a guest on Lena's interview-recording app switches off the camera or leaves, she wants that tile removed and the remaining tiles rearranged.

`VideoCanvasManager::UnsubscribeFromUser()`, in the Zoom plugin's Video SDK example for Windows, does this in a fixed order. It looks the user up in `m_userWindows`, the map of remote users to windows, and does nothing if there is no entry. Otherwise it first calls `unSubscribeWithView` on the user's canvas, passing the same window that was used for the subscription. Only afterwards is the window destroyed.

```cpp
auto it = m_userWindows.find(user);
if (it == m_userWindows.end()) {
    return;
}
HWND hwnd = it->second;

auto canvasIt = m_userCanvases.find(user);
if (canvasIt != m_userCanvases.end()) {
    IZoomVideoSDKCanvas* canvas = canvasIt->second;
    if (canvas) {
        canvas->unSubscribeWithView(hwnd);
    }
    m_userCanvases.erase(canvasIt);
}

DestroyVideoWindow(hwnd);
m_userWindows.erase(it);
```

With the user gone from both maps, `UpdateLayout()` repositions what remains.